# How a Westlaw Deep Research Run Is Started

The CoCounsel Legal plugin's `cocounsel-legal:deep-research` skill gives Claude a fixed order of steps for opening a research run on a question of U.S. law. These are the steps up to the first status check.

1. **Confirm the connection.** The skill depends on the `cocounsel-legal` MCP server, and Claude is to verify that it is available before any research begins. If the server is not connected, the instruction is to tell the user and stop.

2. **Frame the query.** Claude extracts the legal research question from the user's message and states it in clear, natural language. Jurisdictions that the user names are used, up to three. When the user names none, Claude asks which jurisdiction or jurisdictions to use.

3. **Call the start tool.** Research is initiated with this MCP tool:

```
legal_research_start_deep_research(query, jurisdictions)
```

The `query` parameter is a required string containing the legal research question. The `jurisdictions` parameter is optional and takes a list of up to 3 strings, for example `["California", "New York"]`.

4. **Keep the identifier.** The call returns a `conversation_id` together with an initial `status`. Claude saves the `conversation_id`, since subsequent calls use it.

5. **Wait, then check.** The next call is check_deep_research_status, made with the saved `conversation_id`. Before that first check the skill asks for a wait of about 10 seconds, because the server is still setting up.

Steps 2 and 3 treat jurisdictions differently. The tool accepts a call without them, yet the skill's workflow still has Claude ask the user when none have been mentioned.